Faster profit-and-loss (P&L) impact went to clients that rebuilt their systems end-to-end around agents instead of tacking agents onto legacy processes, one consulting firm reported. It argued that an AI transformation has to serve a business strategy and take the business challenges to be solved as its North Star. The firm also cast 2025 as the "year of agents" and 2026 as the year of putting them to work. These observations came from Boston Consulting Group (BCG) in the 2026 State of AI Agents report from Anthropic.